Walls of text are hard to read in Slack, so blank lines should separate distinct thoughts and bullets should replace any sentence that runs through 3+ items. Readers who scan are helped by `*bold*` on names, dates, deadlines and action items. The target length is 1-3 short paragraphs; longer content may fit better in a Canvas, Slack's shareable formatted document. These recommendations belong to the `slack-messaging` skill of the partner-built Slack plugin in anthropics/knowledge-work-plugins.